**What can be done with Zoom Contact Center variable logs**

Listing, reading and deleting are the only actions that the Zoom plugin's Contact Center inventory shows for variable logs, with no create or update operation among them. These requests do not go under the variables path but to a path of their own:

```
GET /contact_center/variable_logs
```

That call is `listVariableLogs`. One log is reached at `/contact_center/variable_logs/{variableLogId}`, where GET retrieves it as `getVariableLog` and DELETE removes it as `deleteVariableLog`.